No new connect token means no connect token Secret to delete. On a Helm install of a Claude Enterprise MCP tunnel where only the domain was wrong and the token stayed the same, the existing Secret remains. Where a new token went into a new Secret, the earlier Secret is removed during cleanup, while the `mcp-tunnel` Secret survives either way. The name to delete is the one written down earlier from `tunnel.connectTokenSecret`.